A developer building scheduling software for a chain of gyms has a Java project that depends on annotation processors and on many third-party libraries. Before adding Java tooling to Claude Code, he asks two things: whether it copes with annotation processing, and whether he must track down the source code of each outside library himself.

The Java LSP (Eclipse JDT.LS) plugin on the Claude marketplace addresses both points. It includes annotation processing support, and it includes automatic source resolution for external libraries, so finding library sources is handled automatically. The plugin is an integration of the Eclipse JDT Language Server with Claude Code, and it supports Maven, Gradle, and standalone Java projects. To run it he needs Java 17+ (JDK) and the `jdtls` binary.